Whether the user's request actually got done is the question that the main metric should answer when comparing agent designs. An eval that already tests this end to end is therefore adopted as the main metric under the Baseline step of Anthropic's single-agent-loop-kit, while a rubric applied to the final answer serves as a good place to begin measuring answer quality. Claude does not pick silently: if an end-to-end eval turns up, it asks the person to confirm which eval is the main one, and no money is spent until that is agreed.